**Worked example: matching Git questions to the Branchline plugin**

Suppose a developer is chatting with Claude about a repository that has gathered many branches, and has the Branchline plugin from the Claude marketplace showing the Git history beside the conversation. Each of the developer's questions lines up with one part of what Branchline displays.

1. *"Which commit is checked out, and where are the tags?"* HEAD is Git's pointer to the currently checked-out commit, and tags are names attached to specific commits. Branchline's branch graph marks both.

2. *"Where does my feature branch stand compared with the main line?"* Branchline shows, for every branch, how it stands against main, the branch into which other work is commonly merged.

3. *"What can I clean up?"* A merged branch is one whose commits have already been brought into another branch. Branchline indicates which of these merged branches can go.

4. *"What did I add when I added this plugin?"* The marketplace listing for Branchline, at claude.com/marketplace/plugins/branchline, shows exactly one included component: a hook called register.tsx.

The first three answers all come from the same view, which combines the branch graph with its tags and HEAD, the comparison of each branch with main, and the indication of removable merged branches. The fourth answer comes from the "What's included" part of the listing, where register.tsx is the only entry and Hook is its stated type.